Once the fix is in and existing sessions are up to date, a paused Claude Managed Agents agent can go back to accepting new sessions. What does not return is any sandbox that was ended when the administrator paused the agent during the risk detection investigation. Lifting the pause takes two clicks: first **Resume**, then the confirmation labeled **Resume agent**.